A winery keeps a short list of tools that any employee may have. Its developer wants a script to say yes automatically when a Claude Enterprise request matches the list, reusing the key that already reads the requests.

That key is a Compliance Access Key, and it can't approve or deny connector requests or set or remove blocks. Those writes need an Enterprise Admin API key with the write scope for connector requests. They belong to the Connectors API, which is in beta for Claude Enterprise, requires `anthropic-beta: ce-connectors-2026-09-16` on every request, and isn't available with HIPAA readiness enabled.

Two details affect the winery's history page. The Activity Feed records each such write in the key's organization with the key as an `api_actor`, so the page should display a key there. A write that changes nothing records no activity, so the script's own call count can exceed the feed's.